**`tools: []` in the Claude Agent SDK**

`tools: []`, an empty array passed to the `tools` option of the Claude Agent SDK, removes all built-in tools from Claude's context. Claude can then use only your MCP tools, such as custom tools registered through `mcpServers`. The setting belongs to the availability layer, which governs whether a tool appears in context, and not to the permission layer, which governs whether a call is approved.

```typescript
options: {
  tools: []
}
```